The Ruby LSP plugin for Claude Code supports five file extensions: `.rb`, `.rake`, `.gemspec`, `.ru` and `.erb`. Its Claude marketplace listing pairs this file support with features such as go-to-definition, hover documentation, code completion, signature help and diagnostics. The plugin integrates the Ruby Language Server into Claude Code and is built on Shopify's open-source Ruby LSP implementation.